**Starting a co-browsing session with a server-issued token**

Co-browsing starts with a token fetched from a server in the Form Completion Assistant quick start, which the Zoom plugin in Anthropic's knowledge-work-plugins repository provides. When the customer clicks "Need Help Completing This Form?", the page POSTs `role: 1`, `formType`, `currentStep` and `userId` to an endpoint that the example calls `/api/form-assistance-token`. It then reads `token` from the JSON response and hands it, as `sdkToken`, to the Zoom Cobrowse SDK session object saved earlier in `sessionRef`. The method that takes it is `sessionRef.start`:

```javascript
const { token } = await response.json();
sessionRef.start({ sdkToken: token });
```